When you estimate the size of a Claude request that carries the assistant's reasoning from the present turn, expect that reasoning to add to the total. The API may strip thinking blocks from earlier assistant turns, on models that keep just the last turn, but the current turn's thinking is treated as input. The token counting endpoint, called as `client.messages.count_tokens` in the Python SDK, reflects this in the `input_tokens` number it returns.